**Can someone lay out how the pieces of the Agent SDK email-agent demo fit together? Where do my listener's calls end up?**

The email-agent demo (`anthropics/claude-agent-sdk-demos`) has four layers:

- **Your code layer:** TypeScript listeners, for example a Finance Labeler, a Newsletter Archiver and a Priority Detector.
- **SDK layer:** the ListenersManager, which hands new emails to listeners, and ListenerContext, which listeners call into.
- **AI layer:** Claude subagents.
- **Email layer:** the IMAP Manager and a database.

ListenerContext does the routing. It sends `callAgent()` to the Claude subagents, which return structured output to it. Operations such as `addLabel()` and archiving go to the IMAP Manager, and `updateEmailFlags()` goes to the database.